**Q: We want to process video frames ourselves in the Zoom Video SDK for Windows. What do we have to implement, and does the SDK still draw anything?**

On the Raw Data Pipe path, your app receives YUV420 frames and must render them itself. Subclass `IZoomVideoSDKRawDataPipeDelegate` and override `onRawDataFrameReceived(YUVRawDataI420* data)`. In that method, convert YUV to RGB and render with GDI, DirectX or OpenGL. Then get the user's pipe and subscribe your delegate, as in this example from the partner-built Zoom plugin's Windows reference (anthropics/knowledge-work-plugins):

```cpp
class MyRenderer : public IZoomVideoSDKRawDataPipeDelegate {
    void onRawDataFrameReceived(YUVRawDataI420* data) override {
        // Convert YUV to RGB, then render with GDI/DirectX/OpenGL
    }
};

IZoomVideoSDKRawDataPipe* pipe = user->GetVideoPipe();
pipe->subscribe(ZoomVideoSDKResolution_720P, myRenderer);
```

The first argument to `subscribe` is the resolution, and the second is your renderer.